**Why an install step works in one place and not another**

A Skill that pulls a package from PyPI or npm, or fetches a GitHub repository, can do so on claude.ai. Running through the Claude API, the same Agent Skill has no network access and cannot install packages at runtime. Skills have a filesystem, bash commands and the ability to execute code, yet what they may download differs between the two. These differences are the platform-specific limitations of the code execution environment in which Skills run.